The processor-side table of the `dpa-review` skill, in the privacy-legal plugin of Anthropic's claude-for-legal repository, covers liability and data location in a customer's Data Processing Agreement. It labels uncapped processor liability "Bet-the-company" and has Claude apply the playbook position on liability for data. For hard data residency, meaning a single country or data center, it notes that the requirement may not match the processor's architecture. Claude is then to apply the playbook position on data location and confirm what the company can actually commit to.